To have a Zoom chatbot answer with the help of a large language model, the model call goes between receiving the user's input and sending the reply. Four stages make up the flow, in the order `User Input → Chatbot receives → Call LLM → Send response`. The partner-built Zoom plugin in the anthropics/knowledge-work-plugins repository records this sequence in its `build-zoom-team-chat-app` skill, where it is titled the LLM Integration Pattern.